**Reading a `4xx` response to a modern MCP request**

A `4xx` reply over HTTP whose body holds no recognized modern error, such as `UnsupportedProtocolVersionError`, marks a Model Context Protocol (MCP) server as legacy: it runs revision `2025-11-25` or earlier. A client that sent a request in the per-request `_meta` style of `2026-07-28` can still connect by switching to the `initialize` handshake, and possibly going one step further to the deprecated HTTP+SSE transport. Supporting both eras in this way is what MCP calls being a dual-era client.